**Bundling several extensions together**

Imagine having some skills, a few agents, hooks that run custom code during the agent lifecycle, and MCP (Model Context Protocol) servers, and wanting them packaged for an agent built with the Claude Agent SDK in Python or TypeScript. You can bundle them and load the bundle by giving its local path. The Agent SDK calls such a package a plugin.